A travel-planning app builds multi-city itineraries with Claude Haiku 5.5 and was designed to take strategic direction from Claude Opus 5.6. The developer then learns that the workspace can't meet the data retention requirement for Opus 5.6 and worries that the design needs rework.

Only one value has to change. In the advisor tool, a beta feature of Claude Platform, an executor model consults an advisor model mid-generation. Claude Opus 5.6 is a Covered Model: it requires 30-day data retention unless the organization qualifies for zero data retention with such models, and this applies in the advisor role as well. Claude Opus 5.5 isn't a Covered Model, and it can advise the same executors as Opus 5.6.

On the Messages API, Haiku 5.5 therefore stays as executor, and the tool definition names Opus 5.5 (only type and model are shown):

```json
{"type": "advisor_20260301", "model": "claude-opus-5-5"}
```